**We're considering eager tool execution for our browser agent. What's the catch if the response gets truncated halfway?**

An action that has begun can't be undone. Early start is the tool runner option `run_tools_eagerly=True` (TypeScript: `runToolsEagerly: true`), used with streaming in Anthropic's Python and TypeScript SDKs, and it lets a call to the beta browser or computer toolset begin while Claude's response is still streaming.

Suppose a click has started and the response is then cut off, for example at `max_tokens`. The click still happens, and Claude never reads its result. The same holds if your own loop over the runner stops early after the call has started.